Connecting Claude Code to Google Vertex AI (now called Google Cloud's Agent Platform) or to Amazon Bedrock can be done interactively, with a setup wizard. The user first runs this command:

```bash
claude
```

When the login prompt appears, the option that opens the wizard for these two providers is labeled **3rd-party platform**.